# How to check that basis labels are on the right document

The quote-build skill of the Claude for Manufacturing plugin produces an internal cost sheet and a customer document. Details of how hours were estimated belong on the first and stay off the second. These steps review a path A line, which is a line priced from text specifications with no drawing.

1. **Confirm that each internal row identifies its operation.** The Op column should show the `op_seq` and a description. The Work center / cell column should hold a value drawn from the routing or from the machine class map.

2. **Read the two method columns.** Path must be routing, actuals, CAM path, feature path or first principles. Cutting data basis, which records where the cutting data came from, must be `plant_library`, `estimator_entered`, `fusion_default` or n/a.

3. **Find the customer block.** A path A document remains inside the usual delimiter:

```
=== CUSTOMER QUOTE — SENDABLE ===
```

4. **Check the title.** It should be "Budgetary estimate". The skill does not title a path A document as a quotation.

5. **Check the assumptions.** They should include: "This is a budgetary estimate based on the written specifications you provided, for planning only. It is not an offer; we will send a firm quotation on receipt of a released drawing."

6. **Look for leaked method terms.** The customer block must say nothing about how the price was estimated. That excludes "ROM", "rough order of magnitude", text specs, path, model, hours and basis. The skill's outbound check treats these like any other basis label and rejects them in this block.